"Does Claude use my location?" is an article in the Anthropic Privacy Center that explains how location data is handled in Anthropic's consumer products. Its scope includes Claude Free, Claude Pro and Claude Max, and it extends to Claude Code when an account on one of those plans uses it. The article does not describe commercial products such as Claude for Work and the Anthropic API, which Anthropic covers separately.